**The skill catalog in Agent Skills**

The skill catalog is the list of available skills that an agent with Agent Skills support shows its model. It is tier 1 of progressive disclosure, the three-tier loading strategy in which the catalog loads at session start, full instructions load on activation, and resources load when referenced. For every discovered skill, the catalog carries the `name` and the `description`. It can optionally carry `location`, the path to that skill's `SKILL.md` file. No particular format is required, so a developer can write it as XML, as JSON or as a bulleted list, whichever suits the stack.